**The plan printed, yet the agent stayed the same**

A developer maintaining a call-center recap tool asks a coding agent to sync two edited Claude Managed Agents files. A plan appears in the output, the command ends, and nothing has been updated.

The command was `ant apply` from the Anthropic CLI (`ant` 2.18.0 or later):

```sh
ant apply agents/summarizer.md environments/cloud.yaml
```

At a terminal, it prints the plan and asks (y)es / (n)o / (d)etails before creating or updating whatever differs. That prompt needs a terminal. In a shell without one, such as a coding agent's, `ant apply` prints the plan and exits, and it applies only with `--yes`.

The developer can run the command personally and answer the question. Alternatively the coding agent shows the dry-run plan and adds `--yes` once the developer says to go ahead, because that flag stands for the user's approval.